**Q: If Claude for Manufacturing can't find the requirement for my nonconformance report, what does it tell me besides "not found"?**

The plugin's ncr-writeup skill tells Claude to state what was searched, so the next person does not repeat the search. Its illustrative example concerns a surface finish requirement on one feature. The note lists the 4471-B drawing package (Rev B and Rev C), the internal spec QS-114, and the Example Aerospace flow-down on PO-4471. It observes that the drawing calls surface finish on two other features but not this one, then closes: "Either it is uncontrolled here, or the requirement lives somewhere I cannot see. This NCR is blocked until someone confirms which." The skill calls that "a complete, honest, useful outcome."